**Linting and scaffolding a web project**

Front-end developer Aisha wants an agent to fix lint errors and start new apps, and she would rather not ask teammates to install anything beyond Node.js.

For one-off npm commands in an Agent Skill's `SKILL.md` instructions, `npx` fits. It ships with npm, which comes with Node.js, so there is no extra install. It downloads a package on demand, runs it and caches it for later use. The form `npx package@version` pins a version for reproducibility:

```bash
npx eslint@9 --fix .
npx create-vite@6 my-app
```

Aisha uses Bun on a side project and wonders about `bunx`. It ships with Bun and is a drop-in replacement for `npx`:

```bash
bunx eslint@9 --fix .
```

`bunx` is appropriate only when the user's environment has Bun rather than Node.js, so her team's skill stays with `npx`.